# Worked Example: Broadcasting Position Updates Within the Zoom Rate Limit

Consider a Windows application built on the Zoom Video SDK that shares a position with everyone in a session through the command channel, the SDK's route for custom messages between participants. The partner-built Zoom plugin in Anthropic's knowledge-work-plugins repository supplies the pieces in its command channel example.

A single update looks like this:

```cpp
Json::Value posData;
posData["x"] = 100;
posData["y"] = 200;
SendJsonCommand(cmdHandler, "position", posData);
```

Inside, `SendJsonCommand(handler, type, data)` assigns `root["type"]` and `root["data"]` on a `Json::Value`. A `Json::StreamWriterBuilder` and `Json::writeString(builder, root)` turn it into text, `std::wstring wideStr(jsonStr.begin(), jsonStr.end())` widens it, and `handler->SendToAll(wideStr)` broadcasts it through the example's `CommandHandler` wrapper. The broadcast rests on `IZoomVideoSDKCmdChannel::sendCommand(user, cmd)`, which the example describes as sending to one user, or to everyone when `user` is NULL, and returning a `ZoomVideoSDKErrors` value.

Repeated updates face a cap of 60 messages per second. The example says that exceeding it produces Error 8 (Too Frequent) and that the sender should add rate limiting:

```cpp
class RateLimitedSender {
    std::chrono::steady_clock::time_point m_lastSend;
    static const int MIN_INTERVAL_MS = 17;  // ~60/sec

public:
    bool SendWithRateLimit(CommandHandler* handler, const std::wstring& cmd) {
        auto now = std::chrono::steady_clock::now();
        auto elapsed = std::chrono::duration_cast<std::chrono::milliseconds>(
            now - m_lastSend).count();

        if (elapsed < MIN_INTERVAL_MS) {
            std::this_thread::sleep_for(
                std::chrono::milliseconds(MIN_INTERVAL_MS - elapsed));
        }

        m_lastSend = std::chrono::steady_clock::now();
        return handler->SendToAll(cmd);
    }
};
```

Suppose an update comes 10 ms after the last one. Since 10 is below 17, the method sleeps for the remaining 7 ms, refreshes `m_lastSend`, and then sends. An update that comes 20 ms later goes out with no sleep.